**Is any account spared when it resends thinking with altered history?**

On Claude Sonnet 5.6, no account is. The answer is also no for Claude Opus 5.6, Claude Fable 5.2 and Claude Mythos 5.2. With Claude Mythos 5.1 the platform matters: calls through the Claude API, Vertex or Foundry are covered for all accounts. In each of these cases, a thinking block sent back after a change to the system prompt, the tools or an earlier message is open to rejection with a 400 saying it is "bound to a different conversation." The rule at work is the preserved-thinking, or history-editing, check.